Omar asked Claude Code to rename a setting across a config file, and the edit went through an in-place stream-editor command. He then tried to roll the session back and found the file still changed. He wants to know whether something broke.

This is the behavior introduced in Claude Code 2.1.309. That release changed `sed -i` to get the standard Bash prompt and to run as written. Before the change, it was handled as a simulated file-edit preview. As a result, a `sed -i` edit is now treated like other Bash edits, and `/rewind` no longer restores it.

When Omar sees the Bash prompt for a `sed -i` command on 2.1.309, he should read the command itself, because that is what will run, and he should not count on `/rewind` to undo it afterward.